**Before organizing Cowork tasks into workspaces**

Someone who wants to group related Claude Cowork tasks under shared files, instructions, and memory should first make sure the desktop app is current. An older installation doesn't meet the requirement, since the projects feature in Cowork calls for the newest Claude Desktop release. To get the app or bring it up to date, go to claude.com/download.